**Choosing between Claude Enterprise and a self-hosted gateway**

The deciding question is whether Claude Code inference has to travel through the organization's own cloud provider. If it doesn't, and features like Claude Code on web and mobile or SCIM provisioning matter, Claude Enterprise may suit the organization better. If routing through its own provider is required, for example for data residency, or is simply preferred, the product built for that case is Claude apps gateway, which the organization hosts itself.